Mei wrote a Ruby research helper with an open-ended `loop` that keeps going for as long as Claude asks for another lookup. She worries that a single awkward question could keep it running with no end. Any Model Context Protocol (MCP) client that loops over tool calls should cap its tool-use turns so that one query cannot loop indefinitely. The Ruby client in the "Build an MCP client" tutorial does this with the `MAX_TOOL_TURNS` constant: it loops at most that many times, running every tool call in each response. When the cap is hit, it keeps the last response's text and notes any unrun tool requests:

```ruby
if response.content.any?(Anthropic::Models::ToolUseBlock)
  final_text << "[Stopped after #{MAX_TOOL_TURNS} tool-use turns]"
end
```

Mei can swap her unbounded loop for this counted one.